Sometimes a defect investigation implicates a supplier while another cause remains the front-runner. Sourcing can still go ahead in that situation, but only as a search explicitly labelled exploratory, with the uncertainty captured in two fields on the supplier-caused flag: `is_leading_candidate` and `competing_candidates`. A missing approval is handled more strictly: the chain blocks and the flag is reported as needing an owner. Both rules are set out in `supplier-escape-to-alternate-source`, a skill in Anthropic's Claude for Manufacturing plugin.